Buy-side and sell-side analysts weighing an investment need a compact view of how a company is valued, what is forecast for it, how its financials are trending and what other analysts expect. S&P Global's partner-built plugin in the anthropics/financial-services repository on GitHub serves that need through its tear-sheet skill. The skill's equity-research reference file specifies a dense snapshot in which each item is there to back or test an investment thesis, and it calls this format the Equity Research Tear Sheet.